**I was going to ask for a 6×6 sensitivity grid, since more scenarios seem better. That's fine under the lbo-model skill, isn't it?**

It isn't. Anthropic's lbo-model skill calls for sensitivity tables with odd dimensions, 5×5 or 7×7, and says never to use 4×4 or 6×6. The reason given is that odd dimensions guarantee a true center cell. In a leveraged buyout (LBO) model built with the skill, that center cell holds the base case, the result under the model's actual assumptions. It is highlighted with a medium-blue fill, `#BDD7EE`, and bold font so that the base case is visually anchored. For more scenarios than a 5×5 offers, 7×7 is the size that fits the rule.